The system prompt preset named `claude_code` is what makes Claude Code add a delegation instruction of its own on Claude Opus 5. A delegation instruction is guidance on when the model should hand work to subagents, the helper agents a harness can launch. No other configuration includes it. With a custom system prompt, or with the system prompt omitted, the developer has to write the delegation instruction and add it to the harness.